Multiagent orchestration in Claude Managed Agents lets one model, the orchestrator, hand work to subagents. Anthropic's internal defect-search benchmark used its `multiagent_20261001` type, with Claude Fable 5.2, Claude Fable 5.1, or Claude Opus 5.5 orchestrating at `high` effort. A single predefined agent served as the subagent at its model's default effort and received one call for each of the 201 corpus parts, with at most 25 calls in flight. Inline agents and dynamic workflows were both off. One closing session, which had no subagents, put the findings together.